The mockups that Lena's design team produces with Claude show buttons and form fields that only resemble the ones in production. Her front-end engineers maintain the true versions in a React component library, and they keep redoing each mockup to match.

Claude Code's `/design-sync` command closes that gap. It takes the components in a React design system's repository and publishes them to claude.ai as a Design System artifact, so designs use the real components. An engineer opens Claude Code in that repository and runs the command at the prompt. A hint is optional, and the design system's name is a typical one:

```text
/design-sync Acme DS
```

The command must run in a local session where artifacts are available, which means a Pro, Max, Ultra, Team or Enterprise plan among other requirements.